**Q: A colleague told me that Claude Sonnet 4 was the turning point for Warp's agent. Is that how Warp's own team describes it?**

Yes. According to Anthropic's Warp case study, Warp's team saw a step-change in coding capability when Claude Sonnet 4 arrived. Until then, Warp's terminal agent had been strong at what the team called "shallow but broad" tasks: translating natural language commands, navigating CLIs and helping developers find the right syntax. With Claude Sonnet 4, the agent could take on full software development lifecycle work, including writing code, running tests, reviewing diffs and debugging across a codebase. Zach Bai, Warp's Head of Product Engineering, said, "With Sonnet 4, the thing we built began working in a way it never had before."